A managed CLAUDE.md in Claude Code can still be kept from loading altogether. Setting `CLAUDE_CODE_DISABLE_CLAUDE_MDS` or `CLAUDE_CODE_SAFE_MODE` from a person's plugin or settings, or `CLAUDE_CODE_SIMPLE` from their settings only, means no CLAUDE.md loads. What is protected is the wording. Managed CLAUDE.md, rules, policy skills and engine-injected content such as a mode's reminder cannot be reworded by a person's plugin at `prompt.section`, `prompt.context`, `prompt.attachment`, `skill.prompt` or `attribution.text`, although `prompt.submit` and its additive context remain available to it. Those five events skip the user tier of installed plugins because the sec-default mod routes them past it.